A broken report refresh should not stop a verification run from finishing. For that reason, when Claude reaches the last stage of checking modernized code against legacy code, a failed report script or an absent `python3` earns a single line of explanation, and Claude moves on to naming the next step. The refresh is attempted with this call, where `$system` stands for the system under verification:

```
python3 "${CLAUDE_PLUGIN_ROOT}/scripts/build_report.py" $system
```

These closing instructions belong to `/code-modernization:modernize-verify`, a command in the Code Modernization plugin for Claude Code, which regards the report as a convenience.